**Timeline: an inquiry through the four gates of Chain 1**

Chain 1 of the claude-for-manufacturing plugin takes a customer RFQ to a released quote. Its intake form contract names four gates along the way, and several of the rules for `quote-build`, the skill that consumes the form, depend on where an inquiry stands.

**At intake.** The manufacturability check runs first and the bid recommendation second. This order is deliberate: a job that cannot be made as specified should be caught now, before anyone prices it. The form preserves the sequence by keeping `constraint_violations` beside the recommendation.

**Step 4, Gate 1.** The open questions are sent.

**Step 5, Gate 2.** The estimator confirms bid or no-bid. A form whose `bid_decision_state` is `draft` has not cleared this gate, so `quote-build` quotes only when the estimator says to during the run, and the quote records that it went ahead on an unconfirmed recommendation. A set `bid_decision_reset` means an earlier confirmation lapsed; the form is handled as `draft` again and the change is named.

**Around the design step.** If `geometry_path` is absent, as on a version 5 form, `rfq-to-quote` classifies the line from `source_documents` before the design step and says that it did so. If `geometry_path` is `A`, there is no design step, any price on that line is a ROM and never a firm quote, and the customer quote states this.

**Step 8, Gate 3.** The design, tolerance reading and operation list are confirmed. Tolerances from `specs` entries with no `reading_basis` are listed here for the estimator as unverified. An entry with no `source_ref` is handled more strictly and is blocked, since a tolerance without a source is an inference and not a requirement.

**Step 11, Gate 4.** The quote is released.